An engineer who has worked on another Claude SDK is now building a streaming helper in the Anthropic SDK for Rust. She knows it should behave like its counterparts and asks how far that expectation reaches.

The CLAUDE.md of anthropics/anthropic-sdk-rust spells it out. Matching the other Claude SDKs covers header semantics, model-visible strings and helper shapes. One such shape is that the accumulated stream returns the non-streaming `Message`, so her helper should end in that type too. Where this SDK has them, matching also covers client-side policies such as the non-streaming `max_tokens`/timeout guard.

The same file says to take structure, naming style and API shape from the language, here Rust, and to put a divergence in the PR description, not in a code comment.